**Starting a workflow from `claude -p` or the Agent SDK without an allow rule**

When your own code should decide whether a Claude Code dynamic workflow, a multi-subagent script, may launch in `claude -p` or the Agent SDK, approve the Workflow tool call from an Agent SDK `canUseTool` callback or the MCP tool given to the `--permission-prompt-tool` flag. Returning `"allow"` from a `PreToolUse` hook works too, except in plan mode, where that approval isn't enough by itself and a permission rule or host approval is needed. Two permission modes offer further routes: letting a classifier review and possibly approve the call is auto mode, and the other is bypass permissions mode.